The `anthropic-workspace-id` header tells the Claude API which workspace a request is for. It is required on every request made with a Developer API key (the secret that lets code call Claude) whose **Scope** was set to **Organization** at creation in the Claude Console. **Organization** is the choice for a key that needs several workspaces, and with it each call has to name one through this header.